**Layout of an MCP Registry `server.json`**

`server.json` describes a Model Context Protocol (MCP) server for the MCP Registry, which is in preview. The registry's example files share one layout. At the top level are `$schema`, `name`, `title`, `description` and `version`, followed by a `packages` array. Each package entry holds `registryType`, `identifier`, `version` and `transport`.

```json
{
  "$schema": "https://static.modelcontextprotocol.io/schemas/2025-12-11/server.schema.json",
  "name": "io.github.username/email-integration-mcp",
  "title": "Email Integration",
  "description": "Send emails and manage email accounts",
  "version": "1.0.0",
  "packages": [
    {
      "registryType": "npm",
      "identifier": "@username/email-integration-mcp",
      "version": "1.0.0",
      "transport": { "type": "stdio" }
    }
  ]
}
```